A mobile developer named Sam had Claude halfway through a refactor when the operations team rolled out a new image. The session came back afterward, but the edits that hadn't been pushed were missing.

Sam's company runs a Claude Code self-hosted environment (public beta, Team and Enterprise plans), where runners execute cloud sessions on its own infrastructure. On `SIGTERM`, a runner waits up to `--drain-wait-sec` seconds for running turns to finish, and the default is `0`. At that default, a restart cuts off any turn still running, and the session resumes on another runner without its unpushed work.

To let turns finish before a rolling restart, the operators make two changes together. They set `--drain-wait-sec` on the runner, and they raise the stop timeout so the supervisor doesn't kill the runner mid-wait. The timeout is `terminationGracePeriodSeconds` on Kubernetes and `stop_grace_period` on Docker Compose.